A screenshot posted to a public forum shows more than intended: a contractor for a camping-gear rental shop asked for help with an error, and the credential for Claude's link to the stock server is readable in the corner. The shop's developer notes that it expires in three weeks anyway and considers waiting.

Waiting puts things in the wrong order. When a credential of a Claude Enterprise MCP tunnel leaks, responding to the leak comes before anything else, including tracking expiry dates, replacing credentials on schedule and checking that the server certificate renews.

The priority also holds on a research preview tunnel, recognizable by a **Beta** badge, **Beta token**, or a missing **Connect tokens** section on its page in claude.ai. Such a tunnel's upgrade guidance normally comes before expiry work, but a leak is handled even before that.